One shared HTTP wrapper sends every Claude API call in a travel-itinerary planner. Its maintainer is adding a way for partner agencies to pay for their own usage and wonders whether to attach the prerelease opt-in header to all traffic, including the setup calls.

The feature is Linked billing, which bills Claude API requests to a customer's Claude organization after the customer approves the developer's OAuth app. It is in beta on the Claude API, and its beta header is `user-profiles-billing-2026-10-01`. Only requests that send `billing_policy` need that header. The wrapper can therefore add it when a request includes `billing_policy`, and requests without that field don't need it for this feature. Parameters and behavior can change during the beta, which is a reason to keep this rule in one place.